**Q: I want our ten most widely used connectors. Do I need to specify a descending sort myself?**

No. On the Claude API's beta Get Connector Usage endpoint (Claude Enterprise plan, `read:analytics` key), `order` defaults to `desc` when `order_by` names a metric, which gives a top-N ranking:

```
GET /v1/organizations/analytics/connectors?date=2026-03-10&order_by=distinct_user_count&limit=10
```

`order` accepts `asc` or `desc`. It applies to `order_by`, or to the default sort field, `connector_name`, when `order_by` is omitted, and for that sort column it defaults to `asc`. Add `order=asc` to the request above for the connectors with the fewest distinct users. Sending `order` without `order_by` returns 400 if the request has `group_by[]` or a filter on `product`, `rbac_group_id` or `user_id`.